**When a support chat gets tricky we bump it from Claude Haiku 5.5 to Claude Opus 5. Bigger model, so it inherits the reasoning, right?**

Size doesn't decide it; a fixed list does, and Claude Opus 5 isn't on it. Besides Claude Haiku 5.5 itself, six models read its thinking blocks: Claude Sonnet 5.5, Claude Sonnet 5.6, Claude Opus 5.5, Claude Opus 5.6, Claude Fable 5.2 and Claude Mythos 5.2. They do so on every platform that offers both models in the switch.

Any other target, including Claude Opus 5 and Claude Fable 5.1, drops the blocks with the reason `model_binding_mismatch` and returns 200, which explains why your escalation looks healthy. Escalating to Claude Opus 5.5 instead would keep what Claude Haiku 5.5 had worked out.